**Newbie question: if I'm abandoning the new self-hosted Claude Managed Agents release, why would I keep its config files around?**

Because repeating the upgrade later overwrites them, and they may hold things that exist nowhere else. Save a copy before you roll back, whether you redeploy the old release or restore a backup. On Kubernetes, copy the new release's values files. On Docker Compose, copy `.env` and `compose.config.yaml` from the new Compose directory; these two might contain your only copy of a secret. The new files are also your reference while editing the old ones, for example when you remove access that the new files no longer allow.